**Controlling how freely Claude acts in Claude Code**

Three questions come up when configuring Claude Code's autonomy. Which actions may Claude take without a prompt? What permission mode should a new session begin in? How should auto mode's classifier judge what is allowed? All three are answered by the permission settings, the family of keys in Claude Code's settings files that covers these decisions. A developer who wants fewer prompts and an administrator who wants tighter limits both work with this family, through keys such as `permissions` and `autoMode`.